**One of my long multi-agent jobs in Claude Code died partway through. Do I have to rerun the whole thing?**

If the job was a workflow, you don't. Workflows are how Claude Code splits a big job across many agents, and since the week of December 7–11, 2026, one that has failed can be resumed. Go to `/workflows` and press `p` to pick it back up instead of starting over. The same key works when nothing failed and you stopped the workflow yourself.